**Finance asked us to cut token spend, so I'm planning to disable thinking across every Claude API call we make. Any downside?**

A blanket switch will hurt your harder calls. Without thinking, Claude answers with no reasoning first. That saves time and tokens on short, routine tasks, and it lowers quality on tasks with several steps. On a supported model such as Claude Haiku 5.5, a one-word ticket label is the kind of work that benefits, while a multistep job is the kind that suffers. A global setting also won't apply everywhere: many models don't allow thinking to be turned off, Claude Sonnet 5.6 being one, and Managed Agents always thinks. Lower effort is the better first step, since it makes responses faster and cheaper while leaving room to think about a rare hard request.